Before automating an agent, a team needs to test it. Manual prompting continues until past bugs are caught. Then Claude reviews without acting until nothing serious that reviewers find slips past it. After that it reviews ahead of human approval, with a pause if reverts climb. The no-action period involves grading on an eval set (test cases defining correct results), assessing live changes and comparing output with team decisions, and any change to a rule, skill or model calls for rerunning the evals. Anthropic names this shadow mode in "The path to an AI-native SDLC".